**Q: I start Claude Code with `--tools` and `--disallowedTools` to restrict what it can do. Do agent team teammates obey those flags?**

Yes, with differences by display mode. An in-process teammate, viewed through the agent panel, runs under the lead session's live allow and deny rules, so `--disallowedTools`, `--tools`, and `--allowedTools` all apply to it. A split-pane teammate, which has its own pane, starts with the lead's command-line deny rules and tool list from `--disallowedTools` and `--tools`. That handoff requires Claude Code v2.1.309 or later, so check your version if you use split panes. `--allowedTools` isn't passed to split-pane teammates. Agent teams are experimental and are turned on with `CLAUDE_CODE_EXPERIMENTAL_AGENT_TEAMS=1`.